The bar-prep-questions skill, from the law-student plugin in Anthropic's claude-for-legal repository, gives Claude three confidence levels for writing a question. Confident means the rule is black-letter in the subject, and the question is written normally. Uncertain means the rule varies by jurisdiction, is a minority rule, or may not be exactly right; Claude flags it inline with `[UNCERTAIN: specific reason]` and tells the student to verify against prep course materials before relying on the question. Don't know means no question is invented, and Claude says: "I don't have a reliable rule for this area; skip or use your prep course."